An internal analytics helper, built on Claude Haiku 3.5, runs small scripts over sales spreadsheets and edits report files. A developer inherits it and wants to jump directly to Claude Haiku 5.5. He has a list of changes that a colleague used when leaving Claude Haiku 4.5 and asks whether it is enough.

It is necessary but incomplete. Messages API code on Claude Haiku 3.5 or Claude Haiku 3 needs every change that applies to Claude Haiku 4.5, such as the new model ID (`claude-haiku-5-5` on the Claude API), recounted tokens, and removal of `temperature`, `top_p`, and `top_k`. Older code also has to upgrade two tools if it uses them:

- The code execution tool moves from `code_execution_20250522` to `code_execution_20250825` or later.
- The text editor tool moves to `text_editor_20250728`.

His helper uses both tools, so both version strings change in its `tools` list.